**An uncited warning at the end of a cited answer**

"Please note that since this information is from an article that hasn't been updated in 12 months, some details of the program may have changed. It would be best to verify the current terms with PetWorld directly." Those sentences ended the reply to a loyalty program question in the Claude Cookbook citations notebook, which runs on `claude-sonnet-5-5`. No citation was attached to them, and each citation elsewhere in the reply drew solely on the document's `data` text. The remark came from a staleness warning in the Claude API document block's `context` field, whose text informs answers but is not citable.